# The structure of "AI Fluency for pK-12 Train the Trainer" on Claude Academy

Claude Academy, found at academy.claude.com, hosts a course called "AI Fluency for pK-12 Train the Trainer". The course is four lessons long, and those lessons are grouped into two named parts of unequal size.

The first part, "Welcome", holds a single lesson, "Introduction: From learner to trainer". The second part, "pK-12 Train the Trainer Kit", holds the other three: "How to use the kit", "Deck and facilitator guide" and "Learner workbook".

| Lesson | Title | Part |
|---|---|---|
| 1 | Introduction: From learner to trainer | Welcome |
| 2 | How to use the kit | pK-12 Train the Trainer Kit |
| 3 | Deck and facilitator guide | pK-12 Train the Trainer Kit |
| 4 | Learner workbook | pK-12 Train the Trainer Kit |

Lesson numbers run across the whole course and do not restart when the second part begins. "How to use the kit" opens the "pK-12 Train the Trainer Kit" part, yet it counts as lesson 2 of 4 because the introduction comes before it. By the same counting, "Learner workbook" is the third lesson inside the kit part and the fourth and last lesson of the course. After it, the course outline ends with an entry labeled "Course complete".